A freelance developer named Tomás wants to know what the install scripts will touch before he runs them on a client's project. The Sentry triage quickstart (`managed-agents/sentry` in Anthropic's claude-quickstarts repository) has two entry points:

```bash
./start.sh
./agents/setup.sh --org <slug> --project <slug>
```

`./start.sh` installs or updates the Sentry plugin for Claude Code, through `.claude/settings.json`, and launches a guided setup.

`./agents/setup.sh` does three things. It writes the org and project slugs, which are not secret, to `sentry-config.json`. It runs `ant apply` to create the Claude Managed Agents agent, environment and vault, and these are recorded in `claude-lock.json`. Finally it runs `oauth_setup.py`, which turns the access that Tomás grants in his browser into an `mcp_oauth` credential in the vault and then probes that credential with `mcp-oauth-validate`.